**`claude auth login` in the cloud session error**

`claude auth login` and the `/login` command are the two sign-in routes that Claude Code began naming in its error for a cloud session started without a claude.ai sign-in. That wording arrived in Claude Code 2.1.290 on October 5, 2026. The same change stopped the message from blaming API-key authentication, which the earlier text had done.

```
claude auth login
```